An HR assistant inherits a folder of old paperwork: a leave request, an equipment request and a training sign-up. All of them have blank lines meant for a pen, so staff print them, write on them and scan them back.

These existing static forms can be converted with Claude. She uploads the prior forms and has Claude make batch edits that add interactive elements, such as text fields, drop-downs and checkboxes that people use in their PDF reader. Her prompt might ask Claude to turn each blank line into a text field and each list of options into checkboxes across all three documents. Afterward she should download the resulting PDFs and test them, since interactivity can't be checked from the preview in chat.